AI Fluency for Scientists (beta), a course on Claude Academy, is written for working scientists in the life sciences. Its intended audience covers three kinds of work: bench science, computational science and clinical science. Learners need no AI experience to take it, so a life scientist who has never used an AI tool can enroll.